The fast decision tree of the Zoom plugin's Meeting SDK Android runbook covers a symptom that it calls "Random event behavior." It traces this to event listeners that were attached multiple times or detached too early. The tree is a short list linking symptoms to likely causes, and the runbook is a preflight checklist in the partner-built Zoom plugin for Claude, meant for use before deep debugging.